A lab manager recently set up two projects in Claude Desktop. One points at a folder on her desktop, and to the other she simply added a few PDFs. She is about to change computers and wants to know which documents will travel in the zip file.

With an export from Claude Desktop on third-party (3P), the answer depends on versions. A project created in Claude Desktop 19.9903.0 or later has only the folders that the user chooses, so its files move only if she chose a folder directly inside the **Projects** folder (by default `~/Claude/Projects`). The desktop folder doesn't qualify.

In Claude Desktop 20.3155.0 or later, files that she adds to a project herself also move, because the app keeps them in such a folder. On the new device, the project's page lists that folder in the **Folder** row and doesn't list the PDFs under **Files**.